While reviewing a colleague's pull request, Aiko notices that a request removing an access group from their Claude Enterprise organization sends no version header. She is unsure whether to block the merge over it.

The request is valid without the header. On the Claude API's beta Delete RBAC Group endpoint, which deletes a role-based access control group, `anthropic-version` is an optional header whose value is a string. If Aiko's team prefers to include it, the API reference example sends `2026-10-21`:

```bash
curl https://api.anthropic.com/v1/organizations/rbac_groups/$RBAC_GROUP_ID \
    -X DELETE \
    -H 'anthropic-version: 2026-10-21' \
    -H "Authorization: Bearer $ANTHROPIC_API_KEY"
```

With or without the header, the endpoint serves Claude Enterprise organizations only, and groups provisioned by an identity provider (source type `"scim"`) cannot be deleted through it while a directory is connected.